Tool input in a streamed Claude Managed Agents (beta) session is handed to the developer's own Rust functions as a JSON value. Both `approve`, which allows or denies a paused call, and `run_custom_tool`, which executes a custom tool, take it alongside the tool's name. Its type is `serde_json::Value`, so a project that uses the Anthropic Rust SDK for this loop brings in the crate by running `cargo add serde_json`.